When streamed reasoning and the streamed answer run together on screen, readers cannot tell where one stops and the other begins. A heading printed as each block opens solves this. In the Claude API TypeScript SDK, the moment a block opens is reported by an event whose type is `content_block_start`, and its `content_block.type` says `"thinking"` or `"text"`.

```typescript
// stream is the result of client.messages.stream({ ... })
for await (const event of stream) {
  switch (event.type) {
    case "content_block_start":
      switch (event.content_block.type) {
        case "thinking":
          console.log("\n[Thinking...]");
          break;
        case "text":
          console.log("\n[Response:]");
          break;
      }
      break;
  }
}
```